# Design note: chunking a bicycle service manual for Claude citations

**Context.** A support assistant built on the Claude Messages API with `claude-opus-5-6` answers questions from a service manual. Each chapter is sent as a `search_result` content block, the block type that lets Claude cite a developer's own content with the `source` and `title` the developer supplied.

**Question.** Should each chapter be one long text block, or several short ones?

**Decision.** Each chapter stays a single search result, with one `source` and one `title`, and its `content` array holds one text block per topic:

```json
{
  "type": "search_result",
  "source": "https://example.com/manual/brakes",
  "title": "Brake Service",
  "content": [
    { "type": "text", "text": "Inspection: Check the pads for uneven wear." },
    { "type": "text", "text": "Adjustment: Center the caliper over the rotor." },
    { "type": "text", "text": "Replacement: Fit new pads as a pair." }
  ],
  "citations": { "enabled": true }
}
```

**Reasoning.** The text block is the smallest unit Claude cites; it does not cite substrings inside a block. If the three topics were merged into one block, a question about caliper adjustment would come back with a citation quoting the entire chapter, and so would every other question. With three focused blocks, the citation boundary can fall around the adjustment passage alone.

**Related feature.** Custom content documents in Claude's Citations feature use this same model, in which a citation points to a range of text blocks by index.

**Constraints.** Citations on search results are off by default, so `"enabled": true` has to be written explicitly. The setting must also be the same on every search result in a request, because a mix of enabled and disabled results returns an error.